Tired of permission prompts, a graduate student named Lena once put `Bash(*)` in her Claude Code settings to approve every shell command. She has since moved to auto mode, where a classifier reviews tool calls instead, and can't tell which of her old approvals still make sense.

Running `/auto-mode-setup` includes a cleanup step. After she accepts the draft and it's saved, Claude Code offers to remove two kinds of `permissions.allow` rules from `~/.claude/settings.json`: those auto mode ignores, such as `Bash(*)`, and those that auto-approve destructive commands. The second kind matters because narrow Bash allow rules stay in effect in auto mode by default and can let a destructive argument through without the classifier seeing it.

Removal is an offer, so Lena decides. On her Pro plan the command requires v2.1.228 or later, or v2.1.233 or later on native Windows.